`allowed_domains` and `blocked_domains` are settings in the Claude Managed Agents agent toolset that restrict `web_search` and `web_fetch`. They matter for self-hosted sandboxes (environments with `config.type: "self_hosted"`, where tools otherwise execute in your container) because these two tools run on Anthropic's servers in both cloud and self-hosted environments. Your sandbox therefore does not contain them. Besides restricting their domains, you can turn the two tools off in the agent toolset.